`bitmovin-observability-collector-integration` is the skill in the Bitmovin plugin for Claude that integrates the Bitmovin Observability (Analytics) collector into a video player. According to its listing, it works with any video player on any platform, and it is meant to be used whenever a developer wants to add Bitmovin Analytics / Observability tracking.